Installing the Discord channel plugin (research preview) and saving its token still leaves two steps before messages to your bot show up in Claude Code. The session has to be relaunched with the channel enabled, and the plugin's MCP server has to be started with the token. For the first, exit and run `claude --channels plugin:discord@claude-plugins-official`. For the second, enter `/mcp reconnect plugin:discord:discord` at the prompt and look for the confirmation `Reconnected to plugin:discord:discord`.